**Lab: build the draining half of a Python wake-up service**

In this exercise you write the coroutine that runs after a `session.status_run_started` webhook has been verified. It claims whatever is waiting in the work queue of a Claude Managed Agents self-hosted environment, runs each item's tools in `/workspace`, and then returns.

Start with the client. It is asynchronous and authenticates with the environment key through `auth_token`. The key comes from `ANTHROPIC_ENVIRONMENT_KEY` and the environment's ID from `ANTHROPIC_ENVIRONMENT_ID`. Also export `ANTHROPIC_WEBHOOK_SIGNING_KEY`, which the same client picks up from the environment when the webhook handler calls `client.beta.webhooks.unwrap()`.

```python
import os
import anthropic

environment_key = os.environ["ANTHROPIC_ENVIRONMENT_KEY"]
environment_id = os.environ["ANTHROPIC_ENVIRONMENT_ID"]
client = anthropic.AsyncAnthropic(auth_token=environment_key)
```

Next, match each requirement to a poller argument:

| Requirement | Argument |
|---|---|
| End the loop when no items remain | `drain=True` |
| Poll without blocking | `block_ms=None` |
| Leave the stop call to `handle_item`, which force-stops the item itself | `auto_stop=False` |
| Re-claim items leased to a dead worker | `reclaim_older_than_ms=2000` |

Finally, iterate the poller with `async for` and await the handler for each claimed item:

```python
async def drain() -> None:
    async for work in client.beta.environments.work.poller(
        environment_id=environment_id,
        environment_key=environment_key,
        block_ms=None,
        reclaim_older_than_ms=2000,
        drain=True,
        auto_stop=False,
    ):
        await client.beta.environments.work.worker(workdir="/workspace").handle_item(
            work_id=work.id,
            environment_id=environment_id,
            session_id=work.data.id,
            environment_key=environment_key,
            work_secret=work.secret,
        )
```

Check that the two item IDs are not swapped: `work_id` takes `work.id`, while `session_id` takes `work.data.id`. The `await` on `handle_item` belongs inside this coroutine. The HTTP handler schedules `drain()` as a background task and does not await it.